Someone without legal training who needs a lawyer before submitting a comment to a regulator is pointed to the referral service run by the profession's regulator. In the US that means the state bar, and in England & Wales the SRA or Bar Standards Board. For Scotland, Northern Ireland, Ireland, Canada and Australia it is the Law Society, while other jurisdictions have their equivalent. This advice, described as the fastest way to start, comes from the `comments` skill in Anthropic's regulatory-legal plugin (claude-for-legal repository).